**The Skill object in a List Skills example response (Claude API)**

In the example 200 response of the Claude API's List Skills endpoint, `GET /v1/skills`, each Skill object in the `data` array has seven fields: `id`, `created_at`, `display_name`, `latest_version_id`, `source`, `type` and `updated_at`. The `source` field is an object, and `type` has the value `"skill"`.

```json
{
  "id": "skill_01JAbcdefghijklmnopqrstuvw",
  "created_at": "2024-10-30T23:58:27.427722Z",
  "display_name": "display_name",
  "latest_version_id": "latest_version_id",
  "source": {
    "type": "custom"
  },
  "type": "skill",
  "updated_at": "2024-10-30T23:58:27.427722Z"
}
```